**Where's the page for adding plugins to Claude? My sidebar doesn't say Plugins.**

Go to claude.ai/customize/plugins. Every method of adding a plugin to your Claude account begins on that plugins page. How you reach it in claude.ai or the Claude desktop app depends on what your interface shows:

- If the sidebar has **Plugins**, select it.
- If the sidebar has **Customize**, select that, then **Plugins**.
- Otherwise, open **Settings > Plugins**, scroll to the bottom, and select **Find and add more plugins**. With no plugins installed yet, select the **Plugins** link there instead.

To see what you've already added, open claude.ai/customize/plugins/yours.